**Where a Cowork session runs affects its retention default**

Cowork sessions produce different kinds of Compliance API transcripts depending on where they run. A session on a user's machine yields a local session transcript with a 6-year default. A session of Cowork in the cloud yields a transcript with no default retention period, and the same is true of transcripts from Claude Tag. The Compliance API groups these cloud Cowork and Claude Tag records as remote session transcripts.